Agent Skill instructions come in three degrees of freedom, each with its own format. High freedom uses text-based instructions. Medium freedom uses pseudocode or scripts with parameters. Low freedom uses specific scripts with few or no parameters. The author picks among them by looking at two properties of the task that Claude will perform: how fragile it is and how variable it is. The level of specificity in the Skill should match those two properties.